**Q: I'd assumed that inside Eve Legal only the engineers work with Claude. Is that so?**

No, the finance team relies on it too. According to Anthropic's case study on Eve Legal, an AI-native platform for plaintiff-side law firms, Eve's finance team uses Claude-built dashboards that watch what the platform's workflows cost. The dashboards raise a flag when the cost of a workflow creeps up week over week. The example given is writing a demand draft: if that workflow becomes more expensive from one week to the next, the dashboards flag the increase.